An online bookshop wants Claude to write short summaries for its back catalog. The C# developer has a loop that sends one request per title and wants to submit the work as a group instead. He already imports `Anthropic.Models.Messages`, yet the types for grouped submission don't show up.

Grouped submission is the job of the Batch API. In the Anthropic C# SDK for the Claude API, Batch API types have a dedicated namespace nested under the messages one: `Anthropic.Models.Messages.Batches`. It takes its own directive:

```csharp
using Anthropic.Models.Messages;          // non-beta request/response types
using Anthropic.Models.Messages.Batches;  // Batch API types
```

The full name keeps `Messages` before `Batches`. Adding the second line gives the catalog job access to the batch types, while the first continues to supply types such as `Model`.